Keeping `drop_block` on after the repairs is part of the design. Consider a Claude API application on Claude Mythos 5.2 that used to inject a per-turn reminder and strip it later, which invalidated subsequent `thinking` blocks under preserved thinking. Once that edit and the others are fixed, the eval is run again on the same frozen inputs with `drop_block` still set, so any remaining invalid reasoning is dropped instead of failing the request. That rerun of the fixed harness is Arm 3 of the three-arm protocol.